3600 seconds is the most that `exp` minus `iat` should come to in a JWT-SVID (identity token) from Idira Secure Workload Access, unless you have increased the maximum lifetime on your federation issuer in the Claude Console. A longer-lived token can be handled from either side: shorten it by reducing the trust domain's `jwt.token_ttl`, or allow it by raising the issuer's maximum. Workload Identity Federation reports this problem under the reason `jwt_lifetime_too_long`.